Every time Jun, a graduate student, prints his MongoDB search results, long lists of numbers bury the article titles. He also cannot see the search score of each match before he passes the articles to Claude.

A `$project` stage, the aggregation pipeline step that formats results, solves both problems. The March 2024 Claude Cookbook tutorial on building a retrieval-augmented generation (RAG) system with Claude and MongoDB places one after its `$vectorSearch` stage, in Python:

```python
{
    "$project": {
        "_id": 0,
        "embedding": 0,
        "score": {"$meta": "vectorSearchScore"},
    }
}
```

Setting `_id` and `embedding` to 0 excludes those two fields, which later steps do not need; `embedding` is the field holding the number lists. The `score` entry adds the vector search score to each returned document, so Jun can view it beside each title.